Every evening, thousands of students open a language-learning app to practice conversation with an AI tutor. The Java backend treats the tutor as disposable: it defines a new one for each practice round and discards the result. The developer suspects that this is the wrong pattern.

Claude Managed Agents, available in the Anthropic Java SDK under `client.beta()`, works differently. An agent is a persistent object that holds the model, system prompt and tools. A session is one run against that agent. The tutor should be created a single time with `client.beta().agents().create(...)`, and the ID that comes back should be saved. Each practice round then calls `client.beta().sessions().create(...)` and passes that saved ID as the session's agent. The app ends up with one agent and many sessions that all point to it by ID.